Six pieces of information go to the attorney when a non-lawyer cannot say that an IP filing was confirmed. Three identify the deadline: asset ID, jurisdiction and deadline type. The others describe the evidence: what appears in the IP management system, what the user thinks was filed and on what date, and the origin of that belief. Meanwhile the deadline is not to be recorded as filed. This guidance comes from the consequential-action gate of the portfolio skill in Anthropic's ip-legal plugin (claude-for-legal repository).